Interactive Connectors are Claude connectors that let Claude take actions in external tools. A connector is an integration between Claude and an outside tool or data source, and the interactive kind goes beyond reading data from that tool. For Claude Enterprise teams reviewing integration options, the defining trait of an Interactive Connector is that Claude can act in the connected tool as well as read from it.